**Q: I've never used Git or a terminal, but I made a little web page with Claude and would love to share it. Can the Nimbus Land plugin put it online without me learning all that?**

Yes, according to Nimbus Land's listing in the Claude marketplace. You say "Deploy this to Nimbus Land," and Claude puts your work online and replies with the link. The listing says that no Git repository or command line is needed. The same phrase works for four kinds of work: an artifact, a page, an app or a project. Your page would be hosted by Nimbus Land, which describes itself as app hosting on servers in Canada.